**Q: Can I rely on every item from a Claude Managed Agents live stream having an ID? I want to key my dedupe logic on it.**

Not every item. Live previews arrive on the stream with no `id`, so there is nothing to look up in a set of seen IDs. Test for the field first and skip previews before the dedupe check. With the TypeScript SDK, where `stream` comes from `client.beta.sessions.events.stream(session.id)`:

```ts
for await (const event of stream) {
  if (!('id' in event)) continue // live previews have no id
  if (!seenEventIds.has(event.id)) {
    seenEventIds.add(event.id)
    handle(event)
  }
  if (event.type === 'session.status_terminated') break
  if (event.type === 'session.status_idle' && event.stop_reason.type !== 'requires_action') break
}
```

Here `seenEventIds` is a `Set<string>` filled while reading history with `events.list()`, and `handle()` is your own handler.